Lever order differs deliberately between the two cost procedures for Claude apps. In the eval-driven search, the model × effort walk, which explores model tiers and effort levels together, comes early, because an eval can detect that a stronger model at lower effort is the cheaper combination. In the no-eval checklist the model comes last. Without an eval to measure quality against, swapping the model is the riskiest change available.